**`top_p=0.9` against `claude-opus-4-7` via the OpenAI client: 400. Isn't `top_p` supported?**

It is forwarded to the model, but this model refuses that value. Anthropic's OpenAI SDK compatibility layer for the Claude API passes `top_p` through, and Claude 4.7 and later models, along with Claude Mythos Preview, respond with a 400 error to anything except `0.99`. Because `0.99` is already the default, omit `top_p` for these models.

A second rule can trigger the same status: a request containing both `temperature` and `top_p` gets a 400 error too. If a shared config injects both sampling fields, remove them for Claude 4.7 and later models.